At a construction firm, Luis is wiring OneLogin to Claude and needs OneLogin to tell Claude each person's email address at sign-in. He isn't sure where that is configured or what to call the field.

This is attribute mapping, part of OneLogin single sign-on (SSO) setup for Claude on Team plans, Enterprise plans and Console organizations with a parent organization. In the Claude app in OneLogin, Luis opens the **Parameters** tab and adds one field:

- **Field name:** `email`
- **Value:** Email, which is OneLogin's Email field for the person

His firm is on Enterprise and will also use SCIM provisioning, which lets OneLogin create, update and delete users in Claude and is limited to Enterprise plans and eligible Console organizations. He must use this same Email field for SCIM, because SAML and SCIM have to send the same email value.